Rapid7 Platform MCP, a plugin in the Claude marketplace that connects an AI product to the user's Rapid7 data, lists ten tools. They fall into two groups that can be told apart by prefix. Four tools sit under `mcpidrcore` and have names beginning with `mcp_idr_core_`, while the other six sit under `mcplogsearch` and have names beginning with `mcp_log_search_`. One full identifier from each group shows the pattern:

```
mcpidrcore.mcp_idr_core_list_investigations
mcplogsearch.mcp_log_search_list_logs
```